A team building a fully custom video user experience on Zoom should pick the Video SDK, while a team that wants Zoom meetings embedded in its app should pick the Meeting SDK. The choice turns on whether the goal is Zoom's meeting experience or a video interface of the team's own design. The partner-built Zoom plugin in Anthropic's knowledge-work-plugins repository states this rule in its Meeting SDK preflight runbook as the SDK selection guardrail.